**Reviewing who gets which action in a Claude CMEK statement**

Someone reading the AWS KMS key policy for an Anthropic customer-managed encryption key (CMEK) can identify the encryption grant by its contents. Its action list has two entries, it names one AWS role as principal, and its resource is the wildcard:

```json
"Principal": {
  "AWS": "arn:aws:iam::915198916910:role/anthropic-cmek-client-us"
},
"Action": ["kms:Encrypt", "kms:Decrypt"],
"Resource": "*"
```

The effect is `Allow`, and the statement holding these fields has the `Sid` `AllowAnthropicCMEKCrypto`.